Whether an Anthropic API key is needed depends on where the agent of the archived Long-Horizon Coding Agent Demo (anthropics/riv2025-long-horizon-coding-agent-demo) runs. A run on Bedrock does without one, while a local run needs the secret `ANTHROPIC_API_KEY`. The demo's other secret is listed as required rather than conditional. It is retrieved from AWS Secrets Manager at runtime, and its variable name is `GITHUB_TOKEN`.